On a Mac running macOS 27.3, a lab technician finds that Claude's clicks and typing in an instrument control panel are unreliable. He had picked **Choose Apps** when he added Claude in System Settings. For computer use, the Claude Desktop feature that lets Claude control the screen, that choice leaves Claude unable to click or type reliably. The feature is on Pro, Max, and Ultra plans, and in public beta for Team and Enterprise.

On macOS 27.3 or later, the Accessibility permission is allowed like this:

1. Go to **System Settings > Privacy & Security > System & App Protection Override**.
2. Remove Claude if it already appears, so that its access can be chosen when it is added.
3. Click **+** and add Claude.
4. Click **Override System Protections**.

He should know what the last step grants: the Claude app can then control his whole Mac.